### Escaping repeated sign-in requests after connecting your computer

Connecting your computer to a Claude Code cloud session can lead the session to ask you to sign in again, and having **Require trusted devices** off does not rule this out. The fix is a fresh cloud session that never gets connected to your computer. Before switching, save what you have: provided the current session is able to push to a repository, sign in and have Claude commit and push. Then open the new session from that pushed branch. The prompt this resolves reads `Sign in again to load this session`.